An agency owner copies the dollar figure from each Claude Code session into a spreadsheet and plans to reconcile his books against the sum. At month's end the sum does not match what the agency was billed.

The `Estimated cost` line in `/usage` is not meant for reconciliation. Claude Code computes it locally, on his machine, from token counts at list price. The exception is when a `modelPricing` table is in effect: an administrator sets one in the organization's managed settings so the figure uses contracted rates, and the line then carries the note `at your organization's configured rates`.

He can run `/usage` and check for that note. Without it, the number reflects list price, which can differ from any rates his organization has contracted. In both cases the figure is an estimate, so his books should rely on the organization's authoritative billing instead.